Picture a Go program calling Claude through `client.Messages.New` in its own loop. The first response is ordinary, the second has a container and stops with `pause_turn` because a server-side tool hit its iteration limit, and the program re-sends to continue. Request three needs one more piece of information than requests one and two did, and so do requests four, five and onward. That piece is the container's ID: with the Claude Go SDK, a hand-written loop includes it on every request made after the first response that has a container.